**If IT pushes an MDM profile for Claude Desktop on third-party (3P), can I still edit my own settings locally?**

That depends on which keys the managed source sets, where a managed source means an MDM profile, a registry policy, or the Linux managed file. Claude Desktop on 3P treats one group of keys, the app-behavior keys, differently from the rest.

When the managed source sets any key that isn't an app-behavior key, the managed configuration takes effect and your locally written values are ignored. When it sets only app-behavior keys, the configuration stays local and you can edit it. The exception in that second case is the set of keys that Claude Desktop takes from the managed source alone.